# Design note: a support assistant on Claude Sonnet 5.5 with two thinking modes

Our assistant runs on Claude Sonnet 5.5 through the Claude API, with some deployments keeping thinking on and others turning it off.

**Turning thinking off.** We send `thinking: {type: "between_tools"}`. The value `disabled` is not an option, because Claude Sonnet 5.5 answers it with a 400 beginning `To turn thinking off on this model, send "thinking": {"type": "between_tools"}`. The setting comes with limits: effort `high` or below, no additional `thinking` field, and no per-message effort change. Leaving thinking on at a lower effort is the alternative.

**Guarding the value.** `between_tools` returns a 400 at effort `xhigh` or `max` and on every model other than Claude Sonnet 5.5. The request builder omits `thinking` in those cases.

**Never rewriting old turns.** Under preserved thinking, Claude Sonnet 5.5 rejects an edited history that carries thinking blocks with a 400, `Invalid signature in thinking block ... bound to a different conversation`. Claude Fable 5.1, Claude Mythos 5.1, Claude Opus 5.5 and Claude Haiku 5.5 share that condition, while Claude Fable 5.2, Claude Mythos 5.2, Claude Opus 5.6 and Claude Sonnet 5.6 return the error on every account. Our transcript is therefore append-only. Changes go through mid-conversation `role: "system"` or tool-change messages, turn-scoped `clear_at` reminders that we never delete, server-side context editing and summary-only compaction.

**One-time repair.** `prefix_mismatch_behavior: "drop_block"` works only with thinking on, so `between_tools` deployments cannot rely on it. They strip the named thinking block plus all later ones and leave text and tool calls intact. If the history holds `role: "system"` messages or two same-role messages in a row, they strip every thinking block.